**Handling repeated sessions while polling**

*Polling Claude Enterprise remote sessions with `order_by=updated_at`, I see the same session several times, sometimes with an unchanged timestamp. Can I skip the repeats?*

Deduplicate them, but still refetch. Repeats from the Compliance API's `GET /v1/compliance/apps/sessions/remote` are normal: runs overlap, and a session that's active mid-run can show up twice in that run. On every poll:

1. Pass each `next_page` token back as `page`, keeping all other parameters identical, until `next_page` is `null`. The list tracks new activity and stops at the present.
2. Merge sessions on `id`, retaining the latest entry.
3. Download the transcript again from `GET /v1/compliance/apps/sessions/remote/{session_id}/messages`, even when `updated_at` is the same as before.
4. Merge the transcript's messages on their own `id`.